Suppose a grader crashes while a Claude app is being evaluated, or a tool throws an exception, the API still errors after retries, a case exceeds its wall-clock ceiling, or a different model than requested serves the response. None of these yields a gradable answer. In the `/claude-api build-eval` workflow, the runner appends one line per such attempt to `errors.jsonl`, noting the class of failure and how many retries occurred. When the call itself completed, the line also carries `model` and `usage`. For each variant (a version of the app being compared), the report puts the number of errors next to the number of cases.